**Our admin hasn't hooked up any integrations yet, so I assume Claude Tag is useless until then. True?**

That's not the case. Claude Tag works the moment Claude is in your workspace, before a single tool is connected, by using the messages, files, and discussion already in the channel. With only that material it can:

- Read through a thread or channels and tell you what matters.
- Find the specific thing you need and show where it came from.
- Turn the channel's discussion into something concrete to work from, which you can take over or keep developing with Claude in the thread.
- Run ongoing work that you set up once, until you stop it.

Starting with these tasks also shows you what Claude already understands about your work.